A stakeholder who asks Claude about "last month" should, under Anthropic's convention, get the last complete calendar month and not the trailing 30 days; "last week" likewise means the last full calendar week and not the trailing 7. Since some tables settle late, queries anchor on `MAX(date)` in place of "yesterday". Claude also has to fix the default timezone and choose between an as-of date and trailing-N days before querying. These rules come from the date windows and timezone section of the warehouse skill skeleton in Anthropic's June 3, 2026 self-service analytics article.